Image input, called vision on Claude Platform, lets a developer send pictures to Claude as `image` content blocks in an API request. The feature belongs to every Claude model. The supported list runs from `claude-opus-5-6`, `claude-sonnet-5-6` and `claude-haiku-5-5` to `claude-fable-5-2` and `claude-mythos-5-2`, and it includes earlier versions such as `claude-opus-4-5-20251101` and `claude-haiku-4-5-20251001`. Because availability is universal, the model ID in a request doesn't have to change when images are added.